**I'm new to this. We use Claude Platform directly, not AWS. What do I need in order to pull our Access Transparency records?**

You need the Compliance API turned on and a key that's able to read the Activity Feed, which is where the records of Anthropic personnel viewing your data are delivered. There are two steps:

1. Set up the Compliance API, then create either a Compliance Access Key or an Admin API key that can read the Activity Feed.
2. Use that key to read the `anthropic_access` events from your Activity Feed.

These steps hold everywhere except Claude Platform on AWS, where requests are signed with AWS credentials instead of using a Compliance API key.